**Five mistaken beliefs about Claude Fable 5.2, corrected**

*"Every new project should start on `claude-fable-5-2`."* The starting point for most workloads is the latest Claude Opus model. Claude Fable 5.2, which is built for demanding reasoning and long-horizon agentic work, is the next step when evals on a Claude Opus model at higher effort still fall short.

*"Claude Mythos 5.2 is the stronger model."* `claude-mythos-5-2` has the same capabilities as Claude Fable 5.2. Access differs: Claude Fable 5.2 is open to all Claude API customers, and Claude Mythos 5.2 requires verification through an Anthropic program such as the Cyber Verification Program.

*"Upgrading from Claude Fable 5.1 means changing only the model ID."* Four changes can break code. A failed prefix check returns a 400 error. Most models can't read Claude Fable 5.2's thinking blocks. The earlier `computer_20251124` computer use tool returns an error everywhere except Amazon Bedrock. With the advisor tool (beta), a Claude Fable 5.2 executor needs Claude Fable 5.2 or Claude Mythos 5.2 as its advisor.

*"The prefix check forces everyone to rewrite something."* The check tests whether content before a thinking block has changed since the model produced it. If Claude Code, claude.ai, Claude Managed Agents, or the Claude Agent SDK builds your requests, nothing changes for you.

*"If reasoning were lost on a rollback, the API would complain."* It wouldn't. Moving a conversation from Claude Fable 5.1 to Claude Fable 5.2 keeps its reasoning, but moving back discards whatever reasoning Claude Fable 5.2 contributed, without any error, since Claude Fable 5.1 can't read those thinking blocks.